`anthropic-version` names the API version that a call to Anthropic's Compliance API runs under, and you must send it with each request to any `/v1/compliance/*` endpoint. Its value has to be an available version, for example `2026-10-21`. This cURL request uses a key with the `read:compliance_activities` scope to fetch the newest event from the Activity Feed, and its last line sets the version:

```bash
curl --fail-with-body -sS \
  "https://api.anthropic.com/v1/compliance/activities?limit=1" \
  -H "x-api-key: $ANTHROPIC_COMPLIANCE_ACCESS_KEY" \
  -H "anthropic-version: 2026-10-21"
```